**We use Synapse for shared biomedical datasets. Can Claude help me find things there, and is anything restricted?**

Claude for Life Sciences includes a Synapse.org connector for this. With it, researchers can discover biomedical data across all of Synapse and view how projects are structured. There is one condition: retrieving information on data assets is for authorized users. So you can use Claude to locate relevant data and understand a project's layout, and if you are an authorized user you can also have it pull information about your data assets.